Priya runs operations at a logistics firm and keeps hearing that colleagues in other departments have built small tools with Claude that she never gets to see. She wants a single place to look through what coworkers have shared and possibly adapt some of it for her own team.

Anthropic's Claude changelog announced such a place on December 9, 2026. It is called Explore, a new page for finding and building on artifacts that coworkers share, such as dashboards and calculators. At the time of the announcement, Explore was in beta and available on web and desktop, so Priya can open it in a browser or in the desktop app. The changelog entry filed it under the Artifacts feature and listed Team and Enterprise as the account types, with the beta open to eligible plans of those two kinds.